**Identity and registration fields in the grant-rfp-writer profile**

The grant-rfp-writer skill in Anthropic's Small Business plugin keeps seven identity and registration fields in its organization profile, each with a stated reason. Legal name and entity type matter because eligibility constantly turns on them. The EIN is required on nearly every application. The UEI (Unique Entity ID) is mandatory for federal awards, and the CAGE code serves federal contracting. SAM.gov status and expiry are tracked because an expired registration is an instant disqualification. State charity registration is required in most states to solicit funds, and the 501(c)(3) determination letter is attached to nearly every foundation application.